Remove RBAC Group Member, a Claude API endpoint for Claude Enterprise organizations only, can be called with curl as follows:

```bash
curl https://api.anthropic.com/v1/organizations/rbac_groups/$RBAC_GROUP_ID/members/$USER_ID \
    -X DELETE \
    -H 'anthropic-version: 2026-10-21' \
    -H "Authorization: Bearer $ANTHROPIC_API_KEY"
```

The command deletes the membership of the User whose ID is in `$USER_ID` from the RBAC Group whose ID is in `$RBAC_GROUP_ID`. It sends the optional `anthropic-version` header and passes `$ANTHROPIC_API_KEY` as a Bearer token. Groups provisioned by an identity provider (source type `"scim"`) cannot be changed with it.